Priyanka, a freelance data analyst, likes to reread old Claude Code conversations when a client returns months later, and she wants to decide for herself how long they stick around. She works both in the terminal and in the Code tab of Claude Desktop.

Two settings are involved. `cleanupPeriodDays` chooses how many days Claude Code keeps transcripts, the saved records of sessions, before deleting them. It can go in any settings file: user, project, local, or managed.

Transcripts from Claude Desktop's Code tab have a key of their own, `desktopSessionCleanupPeriodDays`, which sets an age limit in days for them. Its scope is narrower: user or managed settings only. A project's `.claude/settings.json` or `.claude/settings.local.json` cannot carry it. The simplest arrangement for Priyanka is to put both keys in `~/.claude/settings.json`, the user file, which accepts either one.